The Jedify plugin for Claude, which provides governed business context to users and their AI agents, lists 16 tools on its Claude marketplace page. In the order shown there, they are:

```
ask_a_research_question
ask_a_single_question
ask_an_agent
ask_questions
check_question_status
contextualize
create_share_link
data_collection_strategy
get_questions_data
get_semantic_layer_entities
list_agents
logout
run_sql_query
search_semantic_layer
stop_question
wait_for_completion
```

The list is alphabetical, opening with `ask_a_research_question` and ending with `wait_for_completion`.